A museum's guide app answers visitor questions from exhibit notes and wants to print the quoted passage below each answer. The developer can loop over the references that Claude returns, yet he can't work out how to get a page number or character position from an entry.

Each entry of `TextBlock.Citations` in the Anthropic C# SDK is a `TextCitation` union, a wrapper holding one of several location types, and it must be unwrapped first. One way is to switch on `.Value`. In this snippet, `citation` is one such entry:

```csharp
switch (citation.Value)
{
    case CitationCharLocation c:
        Console.WriteLine($"{c.CitedText} (chars {c.StartCharIndex}-{c.EndCharIndex})");
        break;
    case CitationPageLocation p:
        Console.WriteLine($"{p.CitedText} (pages {p.StartPageNumber}-{p.EndPageNumber})");
        break;
}
```

The alternative is to call the accessor for the wanted type. `TextCitation` offers five: `TryPickCitationCharLocation`, `TryPickCitationPageLocation`, `TryPickCitationContentBlockLocation`, `TryPickCitationsSearchResultLocation` and `TryPickCitationsWebSearchResultLocation`. The switch suits code that handles several types in one place.